**`${CLAUDE_EFFORT}` in Claude Code skills**

`${CLAUDE_EFFORT}` is one of the string substitutions that Claude Code applies to skill content, meaning the instructions in a `SKILL.md` file. It expands to the current effort level, which is one of five values: `low`, `medium`, `high`, `xhigh`, or `max`. Use it when a skill's instructions should adapt to the active effort setting.

```text
The current effort level is ${CLAUDE_EFFORT}.
```